A senior accountant worries that an estimate of how many entries a new consolidation would absorb might include lines an earlier one has already handled. The tres-rollup-rules skill in the TRES Finance plugin for Claude Code guards against this by telling Claude to add `excludeRollups: true` to every discovery and count query:

```graphql
subTransaction(excludeRollups: true) { totalCount }
```

A rollup rule merges repetitive sub-transactions into one entry per interval. The filter drops ROLLUP and ROLLUP_FEE sub-transactions, so counts reflect what a new rule would actually capture, matching the rollup engine's own selection. Without it, groups that a prior rule already rolled up would be double-counted. The similar-looking `onlyRollup: false` is not a substitute: the skill warns that it does not do this and is a no-op.